Eighteen months into a project that has stopped producing results, an assistant professor can't decide whether to push on, change direction or start on an idea she has been saving. She wants a structured way to think it through.

The Scientific Problem Selection skill in Anthropic's Bio-Research plugin is a systematic framework for choosing research problems, based on Fischbach & Walsh's framework. It includes 9 skills covering ideation, risk assessment, optimization, decision trees, adversity planning and synthesis.

The plugin's Research Strategy workflow names three uses for it: pitching a new idea, troubleshooting a stuck project and evaluating strategic decisions. All three apply to her. The stalled work is the stuck project, the saved idea is the pitch, and choosing between them is the strategic decision.